Pointing a Claude Tag channel resource in Terraform at a different Slack channel is a replacement, not an edit. The previous channel is permanently removed from Claude Tag. If the target channel is set up already, the apply behaves like a first apply and clears the settings you left out, except `reply_mode`, which keeps its value. The trigger is a change to the `slack` argument of `anthropic_beta_claude_tag_slack_channel`, under the beta Claude Tag API for Claude Enterprise organizations only.